`lesson.json` is the material-source JSON file used by the `k12-lesson-plan-creation` skill in Anthropic's anthropics/k12-teacher-skills repository. On reaching Step 5 (Output) of the skill's SKILL.md, Claude is told to map science content into it, following the mapping in `references/science.md`. Every path writes that mapping into the file, at step 5a. Otherwise the mapping decides the content and which page carries it, and it never decides layout.